A user steps away for ten minutes, and the next continue request finds the message thread gone, since a thread (beta, Messages API) expires 5 minutes after its last request. The error code is `thread_not_found`. Manual code responds by building a new request from its own records: system prompt, all earlier turns and the new messages, with `thread={"type": "create"}`. The codes `thread_already_continued` and `thread_continue_in_flight` get that treatment too. Two cases end threading instead, as this Python handler for a caught error `e` shows, and unknown codes propagate. The full resend is called a replay.

```python
# code = error.details.error_code; replayed = last reply came from a replay
if code == "thread_unsupported_request" or (code == "thread_not_found" and replayed):
    threaded = False
elif code not in ("thread_not_found", "thread_already_continued", "thread_continue_in_flight"):
    raise
```